**Reacting to changes in a Zoom video session**

When another participant starts or stops sharing a screen, an app built on the Zoom Video SDK for Web learns of it through a listener it has registered:

```javascript
client.on('active-share-change', async (payload) => {
  if (payload.state === 'Active') {
    await stream.startShareView(canvas, payload.userId);
  } else {
    await stream.stopShareView();
  }
});
```

Here `stream` is the media stream returned by `client.getMediaStream()`. The handler illustrates a rule that the partner-built Zoom plugin's video-sdk/web skill marks as critical: "The SDK is event-driven, you must listen for events".